**Q: Does `/ip-legal:takedown --send` check who's signing?**

Yes. Send mode is the part of the ip-legal plugin's takedown skill (from anthropics/claude-for-legal) that drafts a DMCA §512(c)(3) notice, and its Step 5, on accuracy and agent authority, tells Claude to confirm the signer. Three things get established: who is sending the notice, on whose behalf they are sending it, and whether they have the authority to do so. The check sits alongside the perjury statement from §512(c)(3)(A)(vi), in which the complaining party states under penalty of perjury that it is authorized to act on behalf of the owner of the exclusive right. Signer confirmation happens before Step 6, where the notice is drafted.